**Decision guide: choosing a bracket with the Tournament Bracket Maker plugin for Claude**

Three questions settle whether the Tournament Bracket Maker plugin suits an event and which kind of bracket to ask for.

**1. Does the event fit the stated range?**
The plugin's `tournament-bracket-maker` component is described as being for use when someone organizes a tournament, cup, playoff or game night. The organizer may want the bracket itself, the knockout or elimination draw, or the plan of who plays whom. The description covers 2 to 64 teams or players in any sport. A field of 10 players or 64 teams is inside that range, and a field of 80 is outside it.

**2. Straight knockout, or groups first?**
Two formats are on offer.

- Choose a knockout when each match should eliminate its loser from the first round onward.
- Choose a group stage with tables before the knockout when entrants should first play within groups.

**3. Blank or filled in?**
The bracket can be left empty so that it is completed by hand, which suits an organizer who plans to write on the printed sheet as matches finish. It can also come with details already entered: byes (places where an entrant skips a round because it has no opponent), times, courts and the results so far. That last item matters for an event that is already under way, since finished matches can appear on the bracket.